SEP-1577 (Sampling With Tools, created 2025-09-30) listed two advantages for an out-of-scope follow-up in which a Model Context Protocol (MCP) client would call the requesting server's own tools in an agentic loop during sampling, the feature servers use to get model output from clients. First, the SEP called the idea safe, since it is limited to that server's tools. Second, if the mcp-session-id were propagated, any server-side session context and caching could be kept and used.